**Q: I've been over the SAML attribute mapping for our Claude app in Google Workspace twice and it's right. Logins still don't match the provisioned seats. What am I missing?**

Check the Name ID field. It determines the email sent at login, and it is separate from the attribute mapping section, so both need checking. In the app settings, go to SAML → Service provider details and confirm that Name ID is set to Basic Information → Primary email. If it is set to a custom schema field or an alias, it may send a different value than SCIM provisioning does, and Claude requires an exact string match. This applies to Enterprise plans and Console organizations using SCIM provisioning.